**Worked example: a Python migration on Windows with Claude Code 2.1.239**

Suppose a developer has a Python project built on the `anthropic` 0.x package and runs Claude Code 2.1.239 on a Windows machine.

The migration starts with a command added in that release, part of the bundled `claude-api` skill:

```
/claude-api upgrade
```

It moves Python projects from `anthropic` 0.x to 1.x. The skill's Python reference was revised for 1.x in the same release, and it specifies `anthropic.Timeout` for timeouts in place of `httpx.Timeout`.

Next, the developer sets a `/goal` while long-running background work proceeds. Repeat check-ins arrive after 30 minutes, then 1 hour, then every 2 hours, a backoff that replaced the earlier fixed 30-minute repetition. If the developer closes the session and later selects it in the `claude --resume` picker, its active goal comes back with it.

A second session is open on the developer's Mac. Version 2.1.239 made cross-session messaging available on Windows, as it already was on macOS and Linux, so the two sessions can locate each other with `ListAgents` and exchange notes with `SendMessage`. `ListAgents` also tells the Windows session its own name, the one its peer addresses, and both it and `/list-agents` include live teammates.

Finally, the developer runs `/cost`. In a data-residency workspace, the estimate in 2.1.239 includes the 1.1× US-only-inference premium, and the status line and `--max-budget-usd` include it too.